Hard-coded lists of labels worry the lead of a bike-share operator's tooling team: her Python script tallies security results and raises an exception on any label it has not seen. In the Security posture results of Claude Platform's Compliance API, each control carries both `status`, the reason for its result, and `rating`, the result itself. Every `status` maps to exactly one `rating`, currently `passed`, `failed`, `not_attested` or `descriptive`. More values can be added, so the script should count a control with an unknown `status` by its `rating`, and treat an unknown `rating` as not Passed.

```python
KNOWN = {"passed", "failed", "not_attested", "descriptive"}

def bucket(control):
    rating = control["rating"]
    return rating if rating in KNOWN else "unknown, not passed"
```

The function never branches on `status`, so a new reason code still lands in the right tally. `status` remains useful as explanatory text.